**Briefing for executive sponsors of a life sciences AI pilot**

Anthropic's Enterprise AI Transformation Guide for Life Sciences assigns leadership a part in both its readiness self-assessment, the Life Sciences AI Adoption Index, and its 90-day pilot roadmap.

*How leadership is scored.* Executive commitment is weakest when AI is viewed as an IT or informatics project. It improves when the C-suite is interested but faces competing R&D priorities, and it is strongest when the CEO champions AI across drug development with a multi-year commitment. Budget and resources starts at project-based funding tied to individual studies, advances to an annual AI budget with a dedicated informatics team, and tops out at multi-year investment with AI embedded in portfolio planning.

*How the organization is scored.* Change management runs from initiatives that stall on scientific skepticism or IT friction, through mixed and inconsistent use by scientists, to proven practice with high trust among researchers and compliance teams. Cross-functional collaboration runs from siloed R&D, regulatory and manufacturing groups, through regular meetings with emerging shared goals, to integrated teams across discovery, clinical, CMC (chemistry, manufacturing and controls) and regulatory affairs.

*Days 1–30.* The steering committee convenes to confirm the executive sponsor, agree on decision rights and set a meeting cadence. One or two lower-risk, high-value pilots are chosen, such as scientific documentation or literature review, each tied to an exact workflow. The guide cautions that this month yields no output yet, although it determines whether the next sixty days hold up.

*Days 61–90.* After a post-mortem covering workarounds, surprises and adoption patterns as well as headline numbers, the team presents its metrics to the committee against the month-one baselines, seeking budget and sponsorship for the next wave.